**Q: Evaluating Microsoft Foundry as the backend for self-hosted Claude Managed Agents. Any gotchas with tools or speed?**

Tools are well covered. With `inference.provider` set to `foundry`, you get `web_search` and `web_fetch` after turning on web tools, and async tools are available.

Speed is where Foundry differs. Fast mode is a separate model there, not a setting on the standard one. Every request to that model runs in fast mode and costs more than the standard price. For Claude Opus 5.5 the fast model is `claude-opus-5-5-fast`.

The mistake to avoid is setting `fast_supported` on the standard `claude-opus-5-5` model. On Foundry, that makes every turn fail for agents that request fast mode.